An architect at a systems integrator has a client whose core programs are written in a decades-old language and need to move to the cloud. The schedule runs to months. Before proposing a different approach, she wants to watch a tool do this kind of work.

Anthropic's on-demand webinar "Claude Code for Service Delivery," with Boris Cherny, Head of Claude Code, features live demonstrations of Claude Code powering real modernization workflows. Among them are COBOL-to-cloud migrations, meaning moves of systems written in the COBOL programming language to the cloud.

According to Anthropic, these migrations "compress months into weeks." That timeline is Anthropic's own claim, so the architect should attribute it to Anthropic if she repeats it to her client. She can watch the demonstrations at https://claude.com/resources/webinars/claude-code-service-delivery.